Mei works at a company whose organization is managed in Anthropic's Enterprise Admin Console. One morning Claude Code stops answering and tells her she is not logged in. Her habit is to sign in again straight away, and she also has a personal account she could pick.

For these three Claude Code messages, the order of commands matters:

```
Not logged in · Run /status for details
Run /status for details · API Error
no usable credential — see detail
```

Mei should run `/status` first to see the details, and only then consider `/login`. The reason is that logging in to another account with `/login` replaces her Enterprise Admin Console sign-in. Choosing her personal account in a hurry would swap out the organization sign-in she was using for work.